**Is there one "limits" screen per workspace where I cap both cost and request rate?**

There isn't a combined screen. For a Claude Platform workspace, spend limits and rate limits are set on different pages of the Claude Console, so configuring both means visiting two places. After setting one, don't assume the other is in place.

The Claude Code workspace, which Anthropic creates when a member first signs in to Claude Code with a Console account, has its own particulars. Admins can cap its share of the organization's limits at `platform.claude.com/spending/rate-limits`, and it is the only workspace that supports per-user monthly spend limits.